**Q: My teammates keep kicking off our Managed Agents deployment by hand while testing, and those runs clutter my view. Can I see just the ones the timer fired?**

Use the `trigger_type` query parameter of `GET /v1/deployment_runs` in the Claude API (Managed Agents, beta). It takes one of two values. `"schedule"` selects runs fired by the deployment's cron schedule, which is what you're after. `"manual"` selects runs that someone started by creating a session directly against the deployment, like your teammates' tests. The parameter is optional, and leaving it off returns runs of both kinds.

```bash
curl "https://api.anthropic.com/v1/deployment_runs?trigger_type=schedule" \
    -H 'anthropic-version: 2026-10-21' \
    -H 'anthropic-beta: managed-agents-2026-04-01' \
    -H "Authorization: Bearer $ANTHROPIC_API_KEY"
```